**Faults that no human tester would have tried**

Faults that no human tester would have tried have already turned up at a South African bank that uses Claude to test its software. The approach, in which AI agents do the testing, is called agentic testing, and the bank is putting heavy investment into it. That bank is Capitec, which serves over 26 million clients, and both the finding and the investment are described in the customer story that Anthropic published about it.